**Q: Do Claude Startups members get to talk to anyone at Anthropic directly? I think I read there are remote sessions with one of their teams.**

You read correctly. Members of Claude Startups, Anthropic's program for founders building companies on Claude, are able to book virtual office hours with Anthropic's Applied AI team. Anthropic listed the benefit in its October 6, 2026 announcement under the label "Stay close to Anthropic." The office hours belong to what Anthropic calls a support system for growing a business, which it describes as running from reaching new customers to solving technical problems with its team and learning alongside other founders.